A team that calls the Claude API and configures it in the Claude Console needs to know which Enterprise Frontier Safeguards (EFS, in beta) rules apply to it, since several depend on where Claude is used. The rules to follow are those marked with that setup's name, Claude Platform. One such rule says that on Claude Platform, EFS covers every request to every model in a workspace where it is enabled.